**Q: I manage social accounts on several platforms. My understanding is that Adobe for Creativity can both resize a video and produce versions of a post for different networks. Have I got that right?**

Yes, the plugin's Claude marketplace listing names both as uses and gives each its own sample prompt. For resizing videos, it suggests "Resize this video for YouTube shorts." For social variations, meaning versions of one post for several networks, it suggests "Create social variations of this post for Instagram, LinkedIn, and TikTok."

In both prompts the user names the destination platform or platforms. The two uses line up with the listing's general description of Adobe for Creativity, which says the plugin can adapt assets for different platforms using the Adobe Creative Cloud tools it brings together.